**Version comparison: Claude Code before and after 2.1.337 under the Enterprise Admin Console**

Two developers with identical managed settings on their computers can see different behavior after signing in to a console-managed organization, because the Claude Code version decides whether some local settings survive.

| Managed setting on the computer | Before 2.1.337 | 2.1.337 and later |
| - | - | - |
| `permissions.allow` | Stops applying | Applies together with console settings |
| Default permission mode | Stops applying | Persists |
| `agent`, `skillOverrides` | Stop applying | Persist |
| `statusLine` | Stops applying | Applies unless set in the console |
| `allowedMcpServers` | Stops applying, unless the computer also sets `allowManagedMcpServersOnly` | Applies unless set in the console |

The permission mode row deserves attention before an update. If the computer's default is `bypassPermissions`, newer versions keep it after sign-in. Turning on **Disable bypass permissions mode** on the console's **Capabilities** page prevents that.

Other local settings also carry through sign-in: hooks, plugins, managed MCP servers, required versions, model names, cloud credentials, and proxy variables in `env`.

A further group ends at sign-in, and updating doesn't bring it back. Two of its members have a home in the console: `companyAnnouncements`, and `autoMemoryEnabled` where the computer sets it to `false`. Re-enter them there to keep their effect. The rest have no console equivalent. Added directories, `claudeMdExcludes`, and display preferences fall to whatever the developer has configured in their own settings.